**`curl` and `jq` as an alternative to a client SDK**

`curl` and `jq` together can replace a client SDK when you get started with Agent Skills, the Claude API feature that extends Claude with specialized expertise such as document creation. Either toolset is acceptable: an SDK for your language, or these two command-line programs. Whichever you pick, you also need a Claude Console account, available at platform.claude.com, and basic familiarity with making API requests.